**Q: Our spawn-runner hook fires and we have no idea why. Can it tell a lost runner from a resumed session?**

It can when Anthropic sends a reason. Claude Code 2.1.318 (November 4, 2026) added `CLAUDE_RUNNER_SPAWN_REASON` to the environment of the spawn-runner hook in the self-hosted runner orchestrator. The variable says why Anthropic sent the request, with values such as `runner_lost` and `resumed`. Those two are examples, so don't treat them as the full list.

The variable is unset when no reason was sent, and your hook should handle that case:

```bash
case "${CLAUDE_RUNNER_SPAWN_REASON:-}" in
  runner_lost) echo "reason: runner lost" ;;
  resumed)     echo "reason: resumed" ;;
  "")          echo "no reason sent" ;;
  *)           echo "reason: $CLAUDE_RUNNER_SPAWN_REASON" ;;
esac
```